A wedding photographer in Chicago has a shoot across town this afternoon and wants to know what a hired car will cost and how long she will wait for it before deciding whether to drive herself. She already works in Claude and would like the numbers there.

The Uber plugin, listed in the Claude marketplace, gets Uber price and time estimates for any ride option. Its listing says the fare estimates are accurate and real-time, and that they cover trips between any two locations in the United States. Her studio and the venue are both in the US, so the trip falls within that coverage. To use it, she opens the Uber listing in the Claude marketplace, selects "Add to Claude", and asks for an estimate between her studio and the venue.